**Managed Agents: which setting decides whether links in user messages can be fetched, and what values does it take?**

That setting is typed as `BetaManagedAgentsWebFetchURLSourceUserInputParams` in the Claude Managed Agents beta API. It controls whether URLs appearing in the text of user messages may be fetched, and it can be written as a string or as an object. The string options are "all" and "none". The object options are these two:

```json
{"type": "all"}
```

```json
{"type": "none"}
```

Responses use the object form whichever way the value was sent. Code that sends the string "none" and later reads the setting from a response should expect `{"type": "none"}`, not the bare string.